When a counterparty answers a consent request, the deal's closing checklist needs to reflect it. In Anthropic's claude-for-legal corporate-legal plugin, a user records the change by running the command with the item's ID and its new status:

```
/corporate-legal:closing-checklist
CP-002: Acme responded, consent form attached, needs countersignature
```

The dataroom-watcher agent can supply such updates too. Either way, the item is located, and its status and last-updated date are revised. This is Mode 3, "Status update", of the closing-checklist skill.